**`headersHelper` on a `.mcp.json` server in an untrusted folder**

A `headersHelper` set on a server in a project's `.mcp.json` doesn't run while the folder lacks workspace trust in Claude Code. The server still connects, using only its static `headers`. With just a parent folder trusted in an interactive terminal session, the trust dialog appears again, and the helper is held until you accept it. In a `claude -p` or SDK session in a never-trusted folder, the helper isn't run, and Claude Code prints one `headersHelper not run` line per server to stderr.